A startup's engineering lead has a product built on Claude and three complaints from her team at once: the bill keeps growing, the agents carry too much material around as they work, and some answers are not smart enough. She wants one talk that addresses all three instead of three separate ones.

The Code with Claude session "Getting more out of Claude Platform" is organized around exactly those goals: cut cost, manage context, boost intelligence. Its stated aim is to show attendees how to put Anthropic's latest platform capabilities to work, and it does so through live demos. The listed topics are prompt caching; tool search, programmatic tool calling and compaction for long-running agents; and the advisor strategy. She can match each of her team's complaints to one of the session's three goals.